After an acquisition, a fleet-tracking company was told to move its Claude workloads from the Claude API to its new parent's cloud, with the provider still undecided. One engineer's worry was the internal assistant that patches route-rule files: would its file editing survive the move, or fall back to something experimental?

The assistant uses the text editor tool (`str_replace_based_edit_tool`), through which Claude views, creates and edits text files. The tool is a stable feature on each of these:

- Claude API
- Amazon Bedrock, including bedrock-runtime
- Claude Platform on AWS
- Claude Models on Google Cloud, whether Anthropic managed or Google managed
- Microsoft Foundry

Any destination on that list keeps the tool at stable status. It is client-side, so the company's own code goes on doing the reads and edits.